A platform engineer's cleanup step fails now and then with a 400 error. Her script waits for the agent to finish and marks the run as done on the very next line.

She has hit a race in Claude Managed Agents. Even after a session's event stream has yielded `session.status_idle`, the server-side status field on the session record can briefly still read `running`, and an immediate `archive()` call, which marks the session as finished, would return a 400. Code that streams and then archives should first poll `sessions.retrieve` until the status field settles.

The Claude Cookbook supplies a Python helper that does this polling, `wait_for_idle_status`, in its `utilities.py`. She calls it between the stream and the archive, where `client` is the Anthropic Python SDK client:

```python
from utilities import wait_for_idle_status

wait_for_idle_status(client, session.id)
client.beta.sessions.archive(session.id)
```